An engineering lead who has never written a requirements document is covering for a colleague on leave. Before she asks Claude for help, she wants to know what the conversation will look like from start to finish.

The write-spec skill in Anthropic's product-management plugin, invoked as `/write-spec`, lays out five steps in order:

1. Understand the feature: Claude asks what she wants to spec.
2. Gather context: it asks about the problem, users, metrics, constraints and prior art.
3. Pull context from connected tools, where any are connected.
4. Generate the PRD, meaning the product requirements document.
5. Review and iterate: it asks what needs adjusting and offers to expand sections or create follow-up artifacts.

She can therefore expect questions first, a draft at step four, and a round of revision after that.